**Q: Where do I control which files people can pull off a remote box in Claude Desktop?**

Use the `remoteFileDownloads` key, which chooses the files users can download from an SSH host or from a Code session in WSL. It takes `limited`, `all`, or `none` and requires Claude Desktop 5.1231.0 or later. You can set it in four places:

- Device management, through a profile or policy.
- The Enterprise Admin Console.
- A bootstrap response, inside the `codeSurface` object.
- The in-app configuration window, in Claude Desktop 5.11492.0 or later, where the user can change it.

When several of these hold a value, the other keys in the device's profile decide which one applies. Keep in mind that `none` isn't a security boundary, because users can still open the files in Claude Desktop and Claude can still read them.